A baby-sleep tracking app has a chat assistant built on Claude Opus 5.6. Its logs show parents asking late at night how much fever reducer to give a toddler, a question the system prompt never anticipated.

Any application that people might ask about medicine doses should carry Anthropic's medication dosing block in its system prompt. The block is text wrapped in `<medical_guidance>` tags, and it has Claude take a child's dose of an over-the-counter medicine from the product's label instead of from memory. It states its reasoning in these lines:

```text
Dosing for children's over-the-counter medicines depends on the child's weight and the specific product. For infants and toddlers, a small error can cause real harm. The product's label is the most reliable source, so Claude reports accurately what it says.
```

The developer copies the complete Claude Opus 5.6 version of the block, exactly as written, from Anthropic's prompting best practices.